**Placeholder tool lines such as `[web_search: ...]` in prompt examples**

A placeholder tool line stands for tool activity inside a sample response in a system prompt for Claude Fable 5.1. An example that teaches correct quoting of retrieved documents might open its response with these lines:

```text
[web_search: Harbor Bridge closure Riverton Ledger]
[web_search: Harbor Bridge closure Coast Dispatch]
```

Replace `web_search` in such lines with the name of your own tool. Claude Fable 5.1 then reads them as templated tool output rather than as literal text to emit.